**Q: Before I edit a line in anthropic-sdk-rust, how do I find out whether a person or the code generator wrote it?**

Diff the file against the generator's own output. In the Anthropic SDK for Rust repository, a commit that the generator produced carries a `Stainless-Generated-From: <sha>` trailer, and a hand-written commit has none. That SHA is the generator's output for the commit, with no hand-written code in it. Find the latest one, fetch it, and diff:

```
git log -1 --grep='^Stainless-Generated-From: ' --format='%(trailers:key=Stainless-Generated-From,valueonly)'
git fetch origin <sha>
git diff <sha> -- <path>
```

Lines that appear only on your side are hand-written. If your line is in the generated commit, the repository's CLAUDE.md says the fix probably belongs in the generator.